Lucas, a junior developer at a logistics company, sends `{"tags": {"team": "routing"}}` to label a Claude project and gets an HTTP 400 back. The company does have a team label, so the failure puzzles him, until he notices that the administrator created it as `Team`.

With Update Project Tags, the Claude Admin API endpoint in beta for eligible Claude Enterprise organizations, every name in `tags` has to match the `key` of one of the organization's tag keys exactly, and letter case counts. A tag key is the named category that a project's value is stored under. When a name matches none of them, the response is HTTP 400 with `unknown_tag_key` in `error.details.error_code`. Lucas fixes it by copying the exact spelling:

```json
{"tags": {"Team": "routing"}}
```